The setup guide for Enterprise Frontier Safeguards (EFS) on Google Cloud's Agent Platform, supplied by the Anthropic account team, sets the boundary of what the beta feature covers. EFS applies only to the endpoints and models that the guide lists, so anything absent from that list is uncovered. Batch prediction is excluded as well: EFS does not cover it, which means those prompts and responses are not among the ones EFS keeps as encrypted copies.